Moving chat history from one personal Claude account to a second personal Claude account is not something Anthropic supports. A person with two personal accounts might try running a data export on the first and loading the result into the other, but that won't work, because a personal account cannot import exported Claude data.